When the question is how many tokens an organization consumed and what they cost, rather than product analytics such as Claude Code productivity or active users, the answer is the same for both organization types. Whether the organization is on Claude Console or on Claude Enterprise, the API to use is the Usage and Cost Analytics API.